Should a chat box be locked while a slow job runs? A developer of a wedding planning app disables typing during venue availability checks, unsure what to send if the couple writes mid-check.

Locking isn't needed. With async tools on the Claude Messages API, the check is answered immediately with a `tool_result` of `status: "running"`, and Claude can end its turn while it runs. When the user then sends a message, the request depends on whether a result is ready:

- With no result ready, the app sends the message as usual, and the call stays running.
- With a result ready, the late `tool_result` goes before the user's text in the same `user` message.

Claude Haiku 5.5 is the exception to the second case. On that model, the ready result goes in a request of its own, and the user's text follows after Claude's response.